**HTTP hooks in Claude Code**

HTTP hooks are Claude Code hooks that receive event input as a POST request body. Where command hooks report through exit codes and stdout, HTTP hooks report through HTTP status codes and response bodies. To block a tool call or deny a permission, the endpoint returns a 2xx response whose JSON body contains the appropriate decision fields.